**Deprecated-model warning in Claude Code 2.1.183**

The model warning added in Claude Code 2.1.183 appears in two situations: when the requested model is deprecated, and when it is automatically updated to a newer model. In print mode, which is selected with the `-p` flag, the warning is shown on stderr. Its coverage also extends to models that are set in agent frontmatter, the metadata block at the top of an agent definition.